**Q: Why validate first when exporting from TRES? And how would I know which filters a new report needs?**

The tres-report-create skill in the TRES Finance plugin for Claude Code tells Claude to run the tres-mcp `validate_query` tool before executing because it catches argument, type and selection mistakes without creating a junk report. For filters, the skill's advice is to start minimal: trigger with only the export parameters (`exportFormat`, `exportName`, `currency` and `outputFormat`), then let the error messages show which extra filter the report generator requires, and add only what an error demands.